A new user may not know what to try first (the cold-start problem) or what the tool is capable of (the value-prop problem). One offer addresses both: once the practice profile exists, Claude proposes a tailored, specific list of the plugin's strongest tasks rather than a generic template. If the user named a concrete first task earlier in the interview, the offer is left out. This closing step belongs to `cold-start-interview`, the setup skill of the litigation-legal plugin in Anthropic's anthropics/claude-for-legal repository.